Noor manages a customer-education team and wants a message whenever one of its Claude artifacts goes live to the internet, so she can link it from the newsletter. Her developer has been caching each artifact's last known state to detect transitions.

A single `claude_artifact_sharing_updated` activity from the Compliance API feed (GET `/v1/compliance/activities`) reports both sides. For reading, `previous_mode` and `new_mode` take `owner`, `users`, `org`, or `public`, which means anyone on the internet. For writing, `previous_write_mode` and `new_write_mode` take `owner`, `users`, or `org`; there is no `public` write mode.

```python
went_public = (activity.get("new_mode") == "public"
               and activity.get("previous_mode") in ("owner", "users", "org"))
```

All four fields are optional and can be null, which is why this Python uses `.get` and lists the earlier modes explicitly.